# Decision Guide: `Messages.New` or `Messages.NewStreaming` in the Anthropic Go SDK

Go programs can send a Messages request to the Claude API in two ways. Both take a `context.Context` first, since the Anthropic Go SDK handles cancellation through contexts, and both take an `anthropic.MessageNewParams` second. The difference lies in how the answer comes back and where errors appear.

**Choose `client.Messages.New` when the program works with a finished reply**, as a nightly job that labels support tickets would. The call returns a message and an error together:

```go
message, err := client.Messages.New(ctx, anthropic.MessageNewParams{
	MaxTokens: 1024,
	Messages: []anthropic.MessageParam{
		anthropic.NewUserMessage(anthropic.NewTextBlock("Label this ticket: printer jams on page two.")),
	},
	Model: anthropic.ModelClaudeOpus5_6,
})
if err != nil {
	panic(err.Error())
}
for _, block := range message.Content {
	if textBlock, ok := block.AsAny().(anthropic.TextBlock); ok {
		fmt.Println(textBlock.Text)
	}
}
```

The reply is a list of content blocks, so the loop asserts each one to `anthropic.TextBlock` before reading `.Text`.

**Choose `client.Messages.NewStreaming` when the program handles the response as a series of events**, for instance to show output in a terminal while it arrives. This method returns only a stream. In the sketch below, `params` is an `anthropic.MessageNewParams` and `handle` is your own function:

```go
stream := client.Messages.NewStreaming(ctx, params)
for stream.Next() {
	event := stream.Current()
	handle(event)
}
if stream.Err() != nil {
	panic(stream.Err())
}
```

| Question | `New` | `NewStreaming` |
| --- | --- | --- |
| First argument | `context.Context` | `context.Context` |
| What you get | A message and `err` | A stream |
| How you read it | Range over `message.Content` | `Next()` and `Current()` |
| Where errors show up | `err` after the call | `stream.Err()` after the loop |